**Running a Claude agent without building its environment**

Deciding that a feature needs an agent, where Claude picks its own steps and tools, raises a practical matter: something has to run the agent and the tools it uses. A developer can skip constructing that piece by using an environment that is managed for them and handles both. The offering that supplies this environment is called managed agents.